Sofia designs an interactive photo-annotation panel that appears inside a chat host, embedded through the Model Context Protocol (MCP). The panel has its own "choose a picture" button, and she worries that she will need one way of describing accepted files for the panel and a separate one for plain tool calls.

That overlap is why the MCP File Uploads Working Group coordinates with the MCP Apps Working Group. Embedded app UIs may surface their own file pickers, and the file input descriptor format (the declaration that an input is a file) should be reusable in that context. The aim is that a panel like Sofia's can use the same descriptor format as tool input schemas and elicitation requests. The format is still being defined in SEP-2356, which has Draft status.